The credential field `read_only` in the Claude Tag API (beta, Claude Enterprise organizations only) is a Boolean that is `true` when the API can read a Bundle credential but can't update or delete it. Four SDK languages spell the field differently:

| SDK language | Field name |
| --- | --- |
| Java | `readOnly` |
| PHP | `readOnly` |
| C# | `ReadOnly` |
| Go | `ReadOnly` |

Each spelling refers to the same `read_only` value in the credential response.